**Q: Did Anthropic remove `tool_choice` `any` and `tool` from the Claude API altogether? A colleague says forced tool use is dead everywhere.**

No. The restriction depends on the model. Claude Fable 5 and Claude Opus 5 accept both `{"type": "any"}` (use at least one tool) and `{"type": "tool", "name": ...}` (use the named tool).

The models that return a 400 for those two values are Claude Fable 5.2, Claude Mythos 5.2, Claude Fable 5.1, Claude Mythos 5.1, Claude Opus 5.6, Claude Opus 5.5, Claude Sonnet 5.6 and Claude Sonnet 5.5. Even there, `tool_choice` remains a working parameter: `{"type": "auto"}`, where Claude decides, and `{"type": "none"}`, where Claude cannot use tools, are unaffected.